Consulting a session's advisor in Claude Managed Agents opens a thread, just as bringing in an additional agent does, and either one is reported by the beta webhook `session.thread_created`. Should an agent in that multiagent interaction pause for input, the notification is `session.thread_idled`. Workflow runs are covered too: for every thread in a workflow run, all three thread webhooks fire, namely `session.thread_created`, `session.thread_idled` and `session.thread_terminated`.